A backend developer at a logistics company has just cloned a starter repository that her manager recommended for slimming down their router-and-subagents chatbot. She wants to know what is inside before she spends an afternoon on it.

The repository is Anthropic's single agent loop kit, at `anthropics/single-agent-loop-kit` on GitHub. It helps move a multi-agent system, meaning a router or orchestrator in front of specialist subagents, toward one agent loop that loads skills and tools on demand. It has four parts:

- a Claude Code skill, kept in `skill/`
- four scripts
- a reference loop
- a runnable example

Her first stop should be `README.md`, which holds the map of the repository. The same file notes that the kit is a reference implementation, not maintained and not accepting contributions.